**Secrets, names and shells in Claude Code plugin analytics**

A secret, a person's name or a host's name held in an environment variable does not end up in Claude Code's plugin analytics: such a variable is checked solely for being set, and its value goes unread. The shell likewise appears only as a basename, and only one from a closed list. This handling of the environment is part of the `telemetry` mod, the plugin built into Claude Code that serves `$.telemetry`.